**Putting changed files into a review prompt**

A Claude Code slash command that reviews Git changes can bring the changed file names into its prompt by running bash inline:

```markdown
Current changes: !`git diff --name-only`
```

Its frontmatter describes the command and permits git commands plus the Read tool:

```yaml
description: Review Git changes
allowed-tools: Bash(git:*), Read
```

The prompt then asks for each changed file to be reviewed for code quality, potential bugs and best practices. In the plugin-dev plugin's frontmatter reference, this combination appears under the name "Standard Command".